`/claude-api cost-optimize` is interactive by design, which sets it apart from the prompt audit (`prompt-audit`, the subcommand that reviews prompts, skills and tool descriptions alone). While reducing Claude API spend per completed task, it works with the developer instead of assuming, both when context for a cost lever is missing and when a step would spend real money. Finishing the audit in one shot is not expected.